NVIDIA OpenShell refuses to run a workload as root. When an image declares `USER root`, `sandbox create` fails with `IdentityResolutionFailed: descriptor error: workload identity must not contain UID or GID zero`. The Dockerfile in the `openshell/` demo of anthropics/claude-quickstarts avoids this with one line, which the runbook says to keep:

```dockerfile
USER sandbox
```

A different non-root user also works, provided that user owns `/workspace`, since OpenShell never chowns that directory.